# Troubleshooting: Claude Code still reaches Slack after the connector was blocked

**Applies to:** Claude Code running locally in a Claude Enterprise organization with the HIPAA configuration applied.

**Symptom.** An administrator blocked the Slack connector, and the WebFetch tool is off under the HIPAA configuration, but a developer's Claude Code session still exchanges traffic with Slack.

**Cause 1: a shell command or hook.** The block only prevents Claude from using the Slack connector. Programs that Claude Code starts on the computer keep the developer's own access when a connector is blocked and while WebFetch is off, so a command or hook can connect to Slack directly.

*Fix.* In managed settings (administrator-deployed Claude Code settings), add permission rules to limit the commands Claude runs. Require Bash sandboxing with a locked list of allowed hosts, which governs where sandboxed shell commands can connect. For hooks and mods that developers and their plugins add, set the `allowManagedHooksOnly` key, then check what continues to run with it set. Hooks run outside the sandbox, so the host list doesn't cover them.

**Cause 2: a plugin with its own MCP server.** A plugin can ship an MCP server for the same service as a connector, and blocking the connector leaves that plugin working.

*Fix.* Restrict MCP servers in the managed settings you install on each computer. Managed MCP configuration, such as an allowlist of servers, decides which servers load. To control where developers install plugins from, add a marketplace allowlist or blocklist.

**If traffic continues.** Bash sandboxing isn't a security boundary, and developers can exclude commands from it by default. Use device management and firewall tools to limit whatever else runs on the computer.